**Q: The setup cell in the Claude Cookbook's LlamaIndex ReAct notebook has some `nest_asyncio` lines. I assumed that was part of authenticating with Claude. Is it?**

No, those lines have nothing to do with authentication. They are there for running async code in a notebook. The Claude Cookbook's LlamaIndex ReAct agent tutorial (March 2024, Python) includes this in its setup:

```python
import nest_asyncio

nest_asyncio.apply()
```

The reason given in the notebook's comment is that llama-parse is async-first, and executing async code inside a notebook requires `nest_asyncio`. The lines sit in the same setup step as the API key, which probably caused the mix-up. The Claude key is handled separately, through the `ANTHROPIC_API_KEY` environment variable.